**What v2.1.257, v2.1.287, v2.1.293 and v2.1.321 each allow**

Four Claude Code versions matter when choosing a main model and a second model for it to consult. From v2.1.257, Fable 5.1 can be used. From v2.1.287, Sonnet 5.5 can give guidance to an Opus 4.7 or Opus 4.8 main model. From v2.1.293, Haiku 5.5 can serve in either role. From v2.1.321, Fable 5.2 is supported. A new enough version isn't sufficient for Fable, which needs Fable access as well. These minimums apply when pairing models for the advisor tool, which is deprecated.